An empty `thinking` string doesn't make a Claude API thinking block invalid. A thinking block is the part of a response's `content` that holds Claude's reasoning or a progress update, and its `thinking` field can be `""` no matter which `display` value the request set. The condition for validity is the signature: as long as the block has one, it is a valid block.